**Q: Two receipts from Anthropic this month, and I only have one Claude Max subscription. Double charge?**

Check whether you have usage credits enabled. On Claude Pro, Max, and Ultra plans purchased on the web, usage credit purchases are billed separately from the subscription, and every purchase gets a receipt of its own. That covers credits you add yourself, purchases that auto-reload makes automatically, and any usage bundles you buy. So if you use usage credits, two receipts in one month split like this: one is for your Max plan, and the other is for the usage credits that were added. Because auto-reload buys credits automatically, a receipt can arrive without you having made a manual purchase.